A backend engineer at a logistics firm, Tomás, is writing a small HTTP client to follow an agent's activity live. He has the URL and his AWS credentials, but he is unsure which Anthropic-specific headers to put on the request.

His target is the beta Stream Events endpoint for Claude Managed Agents sessions on Amazon Bedrock, `GET /anthropic/v1/sessions/{session_id}/events/stream`. Anthropic's example request for this endpoint sends two such headers:

```
anthropic-version: 2026-10-21
anthropic-beta: managed-agents-2026-04-01
```

The `anthropic-version` header carries the date `2026-10-21`, and the `anthropic-beta` header carries the beta name `managed-agents-2026-04-01`. Both are listed as optional headers for the endpoint. Tomás copies the two values exactly, so that his client matches the example, and in curl he adds each with a `-H` flag.